**Will my prompt be a different size on Claude Fable 5.2 than on Claude Fable 5?**

*We route between a few Fable and Mythos versions. Do I have to keep a separate token count for each one?*

One count serves all of these six: Claude Fable 5, Claude Fable 5.1, Claude Fable 5.2, Claude Mythos 5, Claude Mythos 5.1, and Claude Mythos 5.2. They share a tokenizer, the component that splits text into tokens, and it is the one introduced with Claude Opus 4.7. A given prompt therefore yields the same number on each. If you measure it with the token counting endpoint using `"claude-fable-5-2"`, the result also holds for the other five. It does not carry over to models that came before Claude Opus 4.7.